**Stable response shapes with `Beta`-prefixed types**

If beta file calls in an Anthropic SDK return the same shapes as stable file calls, only with type names that start with `Beta`, the SDK has the updated Files API beta namespace. That version also leaves `files-api-2025-04-14` off its requests. The behavior begins at Python 1.2.0, TypeScript 0.122.0, Ruby 1.67.0, PHP 0.45.0, Go 1.68.0, C# 12.44.0 and Java 2.59.0. Rust has behaved this way since 0.1.0, which was the first release of that SDK.